A shoe retailer's agent can now remember shoppers between visits. The developer who added the feature has one test, showing that a stated preference gets saved, and asks whether that is enough.

The `commerce-evals` skill (commerce-builder plugin, anthropics/commerce-agents) calls for three memory cases:

1. A remark worth keeping is written.
2. An identifier or excluded content is refused, with nothing stored and no error shown to the person.
3. A stored fact changes the next session's pick.

The third case comes with a condition. Its query must return results that contain both the item the fact favors and the item the fact rules out. The skill says to run the search before writing the case, so she checks the actual results from her catalog first and then writes the case around a query that returns both items.